# Decision Guide: Approaches to Long-Running MCP Requests Weighed in SEP-1686

SEP-1686, a Model Context Protocol (MCP) proposal created 2025-10-20, compared several ways to handle slow requests before it settled on the task, a primitive whose state and result a client queries by task ID. The SEP is Final and preserved as a historical record of the experimental feature in the `2025-11-25` specification. The current specification is authoritative, and the draft specification moves tasks to the `io.modelcontextprotocol/tasks` extension.

| Approach | What it offered | Verdict in the SEP |
| - | - | - |
| Transport improvements (#1335, #1442, #1597) | Connection resilience, request retry semantics and stream management for the sHTTP transport | Valuable for scaling and reliability, but not enough alone for task use cases |
| An annotation | A signal that a request may take a long time | No mechanism for status checks or later retrieval |
| A linked status resource | A tool returns a resource that clients subscribe to | Permitted, but convention-based like the `start_tool`/`get_tool` split |
| Async tools (#1391) | An `invocationMode` field (synchronous, asynchronous or both), dedicated tool call fields and server capability declarations | Rejected in favor of the general task primitive |

**When connections drop or streams need managing,** the transport work applies, because it mitigates many reliability problems of extended requests.

**When a host must choose its interface,** it needs to know how the request will execute. Blocking, showing a spinner and letting the user keep working suit different execution patterns.

**When a server already tracks work through resources,** it may continue. Clients will still have no consistent way to tell a status resource from one intended for the model, or to correlate it with the original tool call.

**When clients need standard status checks and deferred results,** the SEP's answer was the task primitive.